**How to wrap one Claude Managed Agents task in a Python function**

Claude Managed Agents is in beta (beta header `managed-agents-2026-04-01`). It separates the agent, a reusable and versioned configuration of model, system prompt, tools, MCP servers and skills, from the session, a running instance of that agent performing a specific task. An application can therefore define the agent and its environment (the configuration for where sessions run) once and pass their IDs to a function like this one, written with the Python SDK for the Claude API:

```python
from anthropic import Anthropic

client = Anthropic()

def run_task(agent_id, environment_id, text):
    session = client.beta.sessions.create(
        agent=agent_id,
        environment_id=environment_id,
        title="Batch task",
    )
    with client.beta.sessions.events.stream(session.id) as stream:
        client.beta.sessions.events.send(
            session.id,
            events=[
                {
                    "type": "user.message",
                    "content": [{"type": "text", "text": text}],
                },
            ],
        )
        for event in stream:
            if event.type == "agent.tool_use":
                print(f"[{event.name}]")
            elif event.type == "session.status_idle":
                break
```

The function opens the stream first and sends the `user.message` event afterward. That user event sets everything in motion: the platform provisions a sandbox, runs the agent loop, executes tools, streams events and finally goes idle.

Nothing in `run_task` names a tool to call. If the agent was created with `claude-opus-5-6`, that model reads the message and determines which tools to use, and Claude Managed Agents carries out those calls. The developer's influence over tools comes earlier, in the agent definition, where specific tools are enabled for that agent.

The `for` loop receives updates in real time while the work proceeds, so tool names print as they are used. It exits on `session.status_idle`, the event the agent emits when it has nothing more to do. The session event stream also allows an application to steer the agent while it runs, although this function only listens after its first message.